**Cowork plugin for writing earnings notes and coverage initiations?**

Use the equity research plugin from Anthropic's financial services plugin set for Cowork. It writes earnings updates and initiating coverage reports, the two document types you're asking about. Beyond writing, it tracks catalysts and screens for new ideas. Equity research is an add-on, so it builds on the financial analysis plugin, the core of the set that supplies shared tools and data connectors. Install financial analysis first, then equity research. The plugins also work in Claude Code. Before any AI-generated report is used in decision-making, a qualified professional should review it.